A developer at a restaurant ordering platform wrote a minimal template to produce a self-signed root for Claude's connection to the menu management tools. The template sets a name and a key and leaves the extensions empty. A reviewer asks whether more is needed.

Three extensions are required on the certificate authority (CA) certificate of an MCP tunnel in Claude Enterprise:

- `BasicConstraints` must be `CA:TRUE`, and it must be marked critical.
- `KeyUsage` must include `keyCertSign`.
- `SubjectKeyIdentifier` must be present.

The third one also matters when the team issues its own server certificate, because that certificate's `AuthorityKeyIdentifier` has to match the CA's `SubjectKeyIdentifier`. The developer should add all three to the template, generate the root again, and inspect the result. Uploading the root to see whether it passes is an unreliable test, since a successful upload doesn't prove that a CA meets every requirement.